Priya runs the front end for a tutoring company. One of her tutors has asked whether she can sit in on two students' video calls at once from inside the company's app, which embeds Zoom meetings. Priya wants a short answer before she promises anything.

The Zoom plugin, a partner-built Claude plugin for planning, building, and debugging Zoom integrations, has a page on this question. It lives in the GitHub repository anthropics/knowledge-work-plugins, inside the plugin's meeting-sdk skill, at `partner-built/zoom-plugin/skills/meeting-sdk/references/multiple-meetings.md`. Its title is "Multiple Meetings and Multiple Instances", and it opens with what it calls a common forum question: "How do I attend two meeting rooms at the same time?" From there, the page covers the core constraint, the practical options that usually work, and what to clarify, so Priya can start by reading it.